**I'm back on a Claude project after months away. For heavy agentic work, which Fable and Opus versions are current, and can I move my code over blind?**

Claude Fable 5.2 (`claude-fable-5-2`) is the latest Fable model, and Claude Opus 5.6 (`claude-opus-5-6`) is the latest Opus model. Don't migrate blind: each has documented breaking changes, along with a description of which features it supports. Anthropic publishes "What's new in Claude Fable 5.2", which also covers pricing, and "What's new in Claude Opus 5.6", which also covers behavior differences. Check the migration guides for breaking changes before moving existing code to either model. If your organization has a zero data retention (ZDR) arrangement, check the model's data retention requirements before using it.